SuperMe is a plugin listed in the Claude marketplace on claude.com. According to its listing, SuperMe brings perspectives from top operator profiles across three areas: product, growth and marketing. The listing introduces the plugin with the tagline "Think it through with the people who've done the work." It also offers an "Add to Claude" link.